`Cipher is (NONE)` is one result of the HTTPS check for the Claude Desktop older-servers change, whose steps apply to Claude for Government and Claude Desktop on third-party (3P):

```bash
openssl s_client -connect git.example.com:443 \
  -cipher ECDHE+AESGCM -groups P-256:P-384:P-521 \
  </dev/null 2>&1 | grep -E 'Cipher is|sigalg'
```

First confirm that the port is right and that no firewall or proxy blocks the connection. Then turn on ECDHE cipher suites that use AES-GCM, and turn on the P-384 curve. Keep the server's current cipher suites turned on too. If the server's certificate has a DSA key, replace it with an ECDSA or RSA certificate.